The `clearance` skill in Anthropic's `ip-legal` plugin (anthropics/claude-for-legal repository) calls its first-pass disclaimer, which says the output is not a clearance opinion, "the loudest guardrail in the plugin." It reasons that under-calling a trademark conflict is a one-way door: a logo on trucks, a product launched, a TM application filed, all with a problem underneath. Over-calling is a two-way door, since the attorney narrows the list in review. The skill therefore tells Claude to stay on the over-calling side.